Producing a very long report or a large structured dataset in a single turn needs room in the output limit. From March 30, 2026, Claude Sonnet 4.6 and Claude Opus 4.6 could be given a `max_tokens` value of up to 300k for such work, and for large code generation too, provided the request included the `output-300k-2026-03-24` beta header. The API on which this raised cap was announced was the Message Batches API.